# Briefing: which law-student skills share the study plan

**Subject.** In the law-student plugin of Anthropic's claude-for-legal GitHub repository, the study-plan skill stores a student's exam preparation schedule in `study-plan.yaml`. Other skills in the plugin either read that plan or record results in it. The results accumulate in `session_history`, a list to which the skill that ran a session (bar-prep-questions, flashcards, drill or irac) appends an entry afterward. The study-plan skill adapts the plan from that list.

**Commands that send results to the plan.**

- `/law-student:session <subject> <n>` writes its results to `session_history`.
- `/law-student:flashcards` can be run with `--session <n>`, and the outcome lands in the plan.
- `/law-student:socratic-drill` appends when a session is completed.
- `/law-student:irac-practice` appends on completion in the same way.

**The command that consults the schedule.** `/law-student:bar-prep-questions` reads the plan to learn which subject is scheduled for today. It therefore works in both directions, since it also adds a history entry once its session is over.

**What the student does with the record.** Two flags of `/law-student:study-plan` matter once sessions have piled up. Running it with `--update` makes the skill re-read `session_history`, adjust the weightings of subjects and fill in the upcoming daily schedule. Running it with `--status` gives a view of the work on deck for today or this week, along with the trend in scores and whatever is slipping.